# How to size a reorder with StockPilot's reorder-policy skill

Anthropic's `anthropics/cwc-workshops` GitHub repository contains the StockPilot workshop from Code with Claude 2026 (Workshop W5), whose materials are not maintained and accept no contributions. StockPilot is an example agent that manages inventory for an outdoor-gear retailer, and the file `agent-decomposition/.claude/skills/reorder-policy/SKILL.md` encodes its rules on whether to reorder a SKU (product item) and in what quantity. The steps below size an order for a SKU that needs restocking.

1. **Read current stock.** Take `on_hand` from the SKU's latest row in `/mnt/user/data/stock_levels.csv`. Add up the warehouses unless the task is warehouse-specific.
2. **Look up the threshold.** The `reorder_point` is stored in `/mnt/user/data/products.csv`.
3. **Compute the sales rate.** Average `units_sold` over the last 14 days of `/mnt/user/data/sales_history.csv` to get `avg_daily_sales`.
4. **Apply the formulas**, using the chosen supplier's `lead_time_days`. The aim is 30 days of cover plus safety stock, minus stock on hand.

   ```
   safety_stock = 1.5 × avg_daily_sales × lead_time_days
   order_qty    = (avg_daily_sales × 30) + safety_stock − on_hand
   ```

5. **Round up** to a multiple of the supplier's `min_order_qty`. In the skill's own example, 699.1 units with a minimum of 50 becomes 700.
6. **Check forecast confidence before ordering.** If a forecast was obtained and its `confidence` is under 0.6, do not place the purchase order automatically. Write an escalation to `/mnt/user/sinks/outbox.jsonl` with the escalation template from the notify-templates skill, and include the forecast's `flags`. The final answer must then state the recommended quantity, that it requires human review, and the reason.